How do you point a stored token at a new MCP server address, or give a sandbox secret a different variable name? In a Claude Managed Agents vault (beta), an update cannot do it. Archive the old credential, then create another. Reusing a key that an active credential in the same vault already holds returns a 409, since each must be unique there. The immutable keys in question are `mcp_server_url` for MCP credentials and `secret_name` for environment variable credentials.